A marketing agency owner named Tomás looks after GoHighLevel for a bakery, a law office and a car wash. In one morning he may need a view of what his agency holds and then move from one client's location to another's.

For that work, the MakeBox for GoHighLevel plugin, which connects the GoHighLevel CRM to Claude through MakeBox MCP, includes the skill makebox-ghl-agency. It does two jobs. It inspects authorized agency-level resources, and it switches among permitted GoHighLevel locations. Both jobs carry a condition: the agency resources have to be authorized, and the locations have to be permitted. Tomás would add the plugin from the Claude marketplace and use makebox-ghl-agency when he wants to go from the bakery's location to the law office's, provided both are among the permitted ones.